**Why agent controls don't reach calls made by sandbox code**

An agent in Claude Managed Agents (beta) has tool settings, approvals and a budget. Code in a `limited` cloud sandbox that holds its own Claude credential can call the Claude API outside those controls. This shapes the choices available when such calls are migrated.

Calls made with another organization's key, and calls that fail with a key from any organization, have to leave the sandbox even while they work. The tempting repair is to substitute an API key or access token from the session's organization, the one that runs the session. The agent's tool settings, approvals and budget don't apply to sandbox calls made with that credential, so the substitution should not be made.

Trusting another organization carries the same gap. It is the fallback for a call that can't be moved: once trusted, that organization's API keys and access tokens work in your sandboxes the way the session organization's do. The agent's controls skip those calls too, and the calls follow the trusted organization's data retention, encryption and region settings. Malicious sandbox code can also send your data there, which is why only an organization you trust with everything in your sandboxes belongs on the list.

Consider a research agent whose script passes drafts to an editing agent through the Claude API. Multiagent orchestration can replace that call if both agents can run in the session's organization and can safely share a single sandbox with its files and vault credentials. Should the editor need to be kept away from those files or credentials, choose another option, such as a narrow custom tool that your application runs or calls from your own servers.